`claude.googleapis.com` is the host for Create External Key on Google Cloud (Anthropic managed). The operation creates an external key config, which records a KMS key for your organization. Its URL includes the project from `$ANTHROPIC_GOOGLE_CLOUD_PROJECT`, the location `global` and the segments `claudeOrganization/invoke`, followed by the usual `/v1/organizations/external_keys` path.

```
https://claude.googleapis.com/v1/projects/$ANTHROPIC_GOOGLE_CLOUD_PROJECT/locations/global/claudeOrganization/invoke/v1/organizations/external_keys
```